**Q: Dream failed. Where's the reason?**

Look at the `error` field on the dream object. In the Claude Dreams API (beta and research preview, header `anthropic-beta: dreaming-2026-04-21`), a dream is the job started by `POST /v1/dreams` to reorganize a memory store from past sessions. Once its `status` is `failed`, `error` is an object with two strings: `type`, a code for the cause such as `timeout` or `internal_error`, and `message`, an explanation written for people to read. Those two codes are examples and not the full list, so allow for other values. With any status other than `failed`, including `canceled`, `error` is `null`.